An `agent.subagent_stream` span, which Claude for M365 emits for a model request that a tool makes by itself, has as its parent the `agent.tool_execution` span of the tool call that started it. With PowerPoint slide workers, the workers' requests and visual checks attach to the `delegate_slides` span, not to the span of a worker's own call. One case has no parent: when several tools are running and the add-in cannot tell which made the request, the span is a root span with a trace ID of its own.